# Worked example: how long Claude Desktop on 3P waits on a quiet gateway stream

Suppose Claude Desktop on third-party (3P) uses a self-hosted LLM gateway, and the administrator sets `inferenceStreamIdleTimeoutSec` to `600`. This key is the stream idle timeout for the gateway provider, in seconds, so the value equals ten minutes. Three requests stall in three different ways.

**Request A: the gateway keeps the stream alive.** It emits keep-alive pings, which can be SSE `ping` events or `:` comment lines, but no model output. While pings arrive, the session waits at least about five minutes and then the 600 seconds on top. The total is at least about 15 minutes.

**Request B: the stream goes silent.** No pings come from the gateway. Each attempt fails a minute or so after 600 seconds of silence, which is roughly 11 minutes.

**Request C: the gateway never returns response headers.** A separate cap applies here, and the attempt fails after 15 minutes at most.

Comparing A and B shows that, at the same setting, a gateway that sends pings gives the model more time to produce output.

**A follow-up question.** The same organization also sets `CLAUDE_STREAM_IDLE_TIMEOUT_MS` in Claude Code's managed settings. Which value governs a session that the desktop app starts? The answer is the 600 seconds, because `inferenceStreamIdleTimeoutSec` takes priority over that variable for app-started sessions while the key is set.

If the administrator later raises the value, the Code tab has a limit: 16 minutes of silence ends its session, so values above 900 change nothing more there.